Upgrade compatibility checks ahead of broad deployment are a feature of one macOS app design for Zoom's Meeting SDK. In that design, meetings are hosted with controls that take roles into account, and the app works through both breakout controllers and participant controllers. The Zoom plugin, a partner-built Claude plugin found in anthropics/knowledge-work-plugins on GitHub, calls this design the training operations console and lists it third in its macOS scenarios.